**The JWKS cache in Workload Identity Federation**

The JWKS cache is Anthropic's stored copy of an issuer's public signing keys, kept for Workload Identity Federation issuers on Claude Platform whose `jwks.type` is `discovery` or `explicit_url`. The cache can lag behind the identity provider. After the provider publishes a new signing key, exchanges of tokens signed with that key might fail with a signature error for up to 1 minute, until the cache refreshes.